**Finding how much each skill was used on a given day**

To see an organization's usage broken down skill by skill for one particular day, a developer can turn to the organization analytics endpoints of the Claude API, which are in beta. The per-skill figures are paginated with a cursor, so a client steps through the results one page at a time. The request that retrieves them is:

```
GET /v1/organizations/analytics/skills
```

In the Claude API reference, this operation is named Get Skill Usage.